**Our US-only inference setting is already on, none of us enabled it, and even our Primary Owner can't turn it off. We did opt out of global routing a while back. Is that related?**

It is. When a Claude Enterprise organization previously opted out of global routing, or has US-only inference requirements written into its contract, the US-only inference setting comes already turned on and can't be changed. Your inference, the model processing behind Claude's responses, runs on servers located in the United States.

As for cost, organizations in this situation stay on their existing pricing terms. Questions about the locked setting or those terms should go to your account team.